**How has AI changed the work at Pacific Community Ventures, according to its own staff?**

Sachi Shenoy, Chief Data Officer of the community lender Pacific Community Ventures (PCV), told Anthropic in June 2026 that AI "is accelerating our work in almost every way, shape, and form." She gave two areas. In lending, PCV had been developing a predictive financial model with AI to augment its underwriters' decisions, so that capital gets to the small business owners who need it faster. AI was also supporting PCV's impact measurement and management work, she said.